**I'm new to this. When I start a Google Cloud migration with the Migration to AWS plugin, how does it learn what I'm running and what I need?**

The first two of its five phases handle that. In the Migration to AWS plugin from the Claude plugin marketplace, the opening phase is called Discover. It parses your Terraform files to build an inventory of your Google Cloud Platform (GCP) resources. The second phase is called Clarify, and it gathers your migration requirements through a structured questionnaire. Discover learns what you run by reading the Terraform files, while Clarify learns what you need by asking you. The Design, Estimate and Execute phases follow.